**Q: Sizing a server for an unpinned plugin marketplace, Claude Desktop on 3P. What traffic per device?**

Unpinned means not fixed to one version. Each device asks the git server for the latest commit, or requests `marketplace.json`, no more than once every 10 seconds per marketplace. After any change, it clones the repository again or downloads the archives needed for the plugins it uses. Versions before 19.39161.0 download every archive that `marketplace.json` lists.

Browsing adds some load in Claude Desktop 20.10192.0 or later. If a user opens the page of a plugin they haven't added, and its files are in an archive or another repository, the device refetches the marketplace and downloads that plugin to show its contents. Nothing is installed, and the download is deleted afterward.